# Official-tier marketplaces and plugin names in Claude Code telemetry

Official-tier marketplaces are the dividing line for plugin names in Claude Code's OpenTelemetry export. A plugin from one of them sends its plugin name and marketplace name to the backend verbatim. For any other plugin that isn't built in, plugin and skill events redact or omit `plugin.name` and `marketplace.name` by default. Plugins from the organization's own marketplace fall on the redacted side.